Does it matter how a token reaches Terraform? A developer at a marina-reservation startup hopes so: she has a login token with the default scopes and wonders whether placing it directly in the provider block lets it manage service accounts.

```hcl
provider "anthropic" {
  organization_id = "00000000-0000-0000-0000-000000000000"
  auth_token      = var.token
}
```

The delivery route changes nothing. With the Anthropic Terraform provider on the Claude API, a token in the block's `auth_token` or in the `ANTHROPIC_AUTH_TOKEN` environment variable counts as the credential that it came from. Her token is still a default-scope login, which is accepted for Claude Managed Agents resources. Service accounts need `org:admin`, from a login with `--scope org:admin` or a federation rule with that scope.

A token obtained from the federation environment variables counts as a federation profile, so its rule's scope decides which resources it can manage.